**Letting monitoring read a locked-down runner**

Tomás is on call for a fintech team whose monitoring machines poll each Claude Code runner VM to see whether it is alive. He is about to limit the runners' outbound traffic to the self-hosted Agent Proxy (public beta) and needs those polls answered. The example nftables runner egress rule, the outbound rule for a runner running directly on a Linux VM, has a line for this in its `runner` chain:

```text
ip daddr <monitoring-range> tcp sport 8080 ct direction reply accept
```

He replaces `<monitoring-range>` with the range that reads the health port. If nothing read that port from another machine, he would delete the line. A different health port means changing `8080`, and a different SSH port means changing the `22` in `oif "lo" tcp dport 22 reject`. To collect session metrics as well, he copies the monitoring line for port `9464`.